`IZoomVideoSDKAudioSender::send()`, the Zoom Video SDK method that delivers virtual-microphone audio, should be fed in 20 ms chunks. At 32000 Hz mono, one such chunk holds 640 samples, which is 1280 bytes of 16-bit PCM. The Zoom plugin's Windows "Send Raw Audio" example sizes its buffer from those numbers:

```cpp
// Send 20ms chunks (640 samples at 32000 Hz)
const int SAMPLES_PER_CHUNK = 640;
const int BYTES_PER_CHUNK = SAMPLES_PER_CHUNK * sizeof(short);
```